**Claude Mythos 5.2: four changes inherited from Claude Fable 5.2**

Claude Mythos 5.2 (verified organizations only) brings Claude Mythos 5 users four of the changes that Claude Fable 5 users meet on Claude Fable 5.2:

1. Forcing a tool with `tool_choice` `any` or `tool` returns a 400 error.
2. Editing earlier turns invalidates `thinking` blocks, the model's stored reasoning.
3. `computer_20251124` returns a 400 error outside Amazon Bedrock, so computer use declares `computer_toolset_20260801`.
4. With the advisor tool (beta), the advisor must be Claude Fable 5.2 or Claude Mythos 5.2.